# Design note: what users cannot change in Claude Code for Claude for Government

The managed settings that connect the Claude Code command-line tool (early access) to Claude for Government fix several values so that they stay as the administrator set them.

**Placement provides the enforcement.** Three delivery forms are enforced: a system file, a macOS configuration profile, and a machine-level Windows policy. An administrator therefore needs the ability to place a system-level file or policy on the device. Once it is there, a matching key in a user's own settings cannot displace the managed value.

**Sign-in has one route.** Two required keys define it:

```json
"forceLoginMethod": "gateway",
"forceLoginGatewayUrl": "https://<claude-for-government-host>/gateway-api"
```

With the first, Claude Code presents only a **Cloud gateway** screen instead of its set of sign-in choices. The second supplies the Claude for Government gateway address for that screen, with the placeholder standing for the host; the address carries no credentials.

**Three variables are pinned to empty.** The required `env` block includes these entries among its variables:

```json
"ANTHROPIC_CUSTOM_HEADERS": "",
"CLAUDE_CODE_EXTRA_BODY": "",
"CLAUDE_CODE_EXTRA_METADATA": ""
```

They can look removable because they hold no value, but each one is required and must be an empty string. Setting them in the managed block means that neither a settings file belonging to a user nor one inside a repository can alter them.